Reviewing saved sessions for a physics homework helper, a developer sees entries like this and adds a cleanup step that discards them as blank:

```json
{ "type": "thinking", "thinking": "", "signature": "..." }
```

That step should come out. On the Claude API, a thinking block with empty text is complete, because the reasoning is stored, encrypted, in its `signature`. For models with preserved thinking, such as Claude Haiku 5.5, skipping these blocks does damage in either case. If the cleanup catches all of them, Claude loses that reasoning. If it catches only some, it leaves a gap that makes the thinking after it invalid, so the request fails the prefix check and can get a 400 error. The helper should return the full `content` array of each response in order, empty-looking blocks included.